**Comparing RTMS start and stop events across Zoom meetings, webinars and Video SDK sessions**

Zoom announces RTMS streams through webhook events, with one pair of events per product. The Zoom plugin in Anthropic's knowledge-work-plugins repository documents all three pairs. A start event is sent when the stream is ready, and a stop event is sent when it ends. Each payload holds `account_id` and a nested `object`.

| Event | Fields in `object` |
|---|---|
| `meeting.rtms_started` | `meeting_id`, `meeting_uuid`, `host_id`, `rtms_stream_id`, `server_urls`, `signature` |
| `webinar.rtms_started` | the same six fields as meetings |
| `session.rtms_started` | `session_id`, `rtms_stream_id`, `server_urls`, `signature` |
| `meeting.rtms_stopped` | `meeting_id`, `rtms_stream_id` |
| `webinar.rtms_stopped` | `meeting_id`, `rtms_stream_id` |
| `session.rtms_stopped` | `session_id`, `rtms_stream_id` |

Meetings set the baseline. Their start event includes a `wss://` address in `server_urls`, for example `wss://rtms-sjc1.zoom.us/...`.

Webinars differ in event name but not in identifier. A webinar payload uses `meeting_uuid`, not `webinar_uuid`, and both the signature and the connection flow are identical to those for meetings.

Video SDK sessions are the exception. Their payloads carry `session_id` instead of `meeting_uuid`, and the substitution extends to authentication: the HMAC signature must use `session_id` where a meeting would use `meeting_uuid`.

Stop events are shorter than start events. None of the three documented stop payloads shows `server_urls` or `signature`, while `rtms_stream_id` appears in all six events.